**Q: How far does turning up effort move Claude Fable 5.1 on chart reading? Small nudge or big jump?**

On Chartography, a 100-question chart benchmark that Anthropic ran on Claude Managed Agents, Claude Fable 5.1 with no advisor scored:

| Effort | Score | Runs |
| --- | --- | --- |
| `low` | 62.5 | two, August 24, 2026 |
| `medium` | 67.5 | two, August 24, 2026 |
| `high` (default) | 80.0 mean | 82, 79 and 79, October 7, 2026 |

The larger step is from `medium` to `high`, but those runs are weeks apart, and the August ones used the platform's launch serving settings. Six August attempts also hit the 15-minute session cap and scored 0. Run-to-run spreads on this benchmark reached up to 10 points, which is wider than the gap between `low` and `medium`.